**Deciding whether a mass proof failure needs escalation**

One question comes first when each newly served Access Transparency event stops matching the signed root hash of the beta transparency log: is the verifier current? If it is, treat the result as a security finding. If it is behind, set aside a duplicate of the state file and the run's output, upgrade, and repeat the check using the original state file, not the duplicate. Errors that persist at that point are also a security finding. The verifier is Anthropic's `axt-verify`, and the file is the one named by `--state`.